The BigID plugin is listed on the Claude marketplace at claude.com/marketplace/plugins/bigid. It bundles two kinds of components. One is the official BigID MCP (Model Context Protocol) connector. The other is a set of skills, which the marketplace listing describes as "optimized." According to that listing, the plugin's aim is to help users explore, manage and act on their data.